**Connection string options to verify before upgrading from 0.18.0**

`sslmode=verify-full` or `require_auth=scram-sha-256` should appear in every database connection string that uses a password when you upgrade self-hosted Claude Managed Agents from 0.18.0 to 0.20.0:

```
sslmode=verify-full
require_auth=scram-sha-256
```

One of the two is enough. Without either, an impostor host can collect your database password. The second works only if your database and any pooler support SCRAM authentication. The Docker Compose stack's own connection string needs no change.